Questions typed into a trivia app arrive full of spaces and question marks, and its developer has been swapping those characters by hand before gluing the text onto a Wolfram Alpha web address. The Claude Cookbook recipe "Using the Wolfram Alpha LLM API as a tool with Claude" (April 3, 2024) handles this in a Python function, `wolfram_alpha_query(query)`, which does the lookup when Claude asks for one. It URL-encodes the query with `urllib.parse.quote` and sends a GET request with a timeout of 30:

```python
import urllib.parse
import requests

def wolfram_alpha_query(query):
    encoded_query = urllib.parse.quote(query)
    url = (
        f"https://www.wolframalpha.com/api/v1/llm-api?input={encoded_query}&appid={WOLFRAM_APP_ID}"
    )
    response = requests.get(url, timeout=30)
    if response.status_code == 200:
        return response.text
    else:
        return f"Error: {response.status_code}: {response.text}"
```

The encoded question goes in the `input` parameter. `WOLFRAM_APP_ID`, which holds the developer's Wolfram Alpha App ID, goes in `appid`.